Teams that use custom model names behind an LLM gateway set them through environment variables in Claude Code. Claude for Excel, PowerPoint, Word and Outlook get such names another way: the add-in reads them from the model list that the gateway publishes. That behavior applies when the gateway speaks the Anthropic API format, which the add-in manifest declares as follows:

```
gateway_api_format: anthropic
```